An eDiscovery vendor's connector must collect every claude.ai chat at a Claude Enterprise customer that was updated on or after June 1, 2025. The draft downloads the whole history and discards older rows locally.

The Compliance API's List chats endpoint can apply that cutoff itself:

```bash
curl --fail-with-body -sS -G \
  "https://api.anthropic.com/v1/compliance/apps/chats" \
  -H "x-api-key: $ANTHROPIC_COMPLIANCE_ACCESS_KEY" \
  -H "anthropic-version: 2026-10-21" \
  --data-urlencode "order_by=updated_at" \
  --data-urlencode "updated_at.gte=2025-06-01T00:00:00Z" \
  --data-urlencode "limit=100"
```

`updated_at.gte` sets the lower time bound, and `order_by=updated_at` supplies the sort key that this bound must be paired with. No `user_ids[]` appears, so the query covers every chat the key covers. The environment variable holds a Compliance Access Key with the `read:compliance_user_data` scope. The response carries chat metadata in `data`, plus `first_id`, `last_id`, and `has_more` for paging.